**Compiler placement**

Compiler placement is an important design decision in step 3 (translate everything) of Anthropic's process for code migrations with Claude Code. Mike Krieger ran the TypeScript compiler inside every loop because it checks a unit in seconds. Jarred Sumner banned the compiler from the loop entirely in the Bun port and deferred it to step 4, because cargo takes minutes. Steps 4, 5 and 6 (compile, run, and match behavior) share the same loop architecture and need progressively less human judgment. Step 4 may often dissolve into step 3, depending on the language and size of the migration.